Can a token already minted through Workload Identity Federation on Claude Platform be redirected to a second workspace? It cannot, since the token was scoped to one workspace when the exchange ran. Reaching the second workspace means performing another exchange that names it. For an Anthropic SDK application configured through federation environment variables, the workspace that each exchange scopes the token to is the one whose `wrkspc_...` ID is in `ANTHROPIC_WORKSPACE_ID`.